The "Historical Cash Flow" sheet is Sheet 2 of the historical workbook in Task 2 of Anthropic's initiating-coverage skill. Operating activities start from net income and include depreciation and amortization, stock-based compensation, changes in working capital (receivables, inventory, payables) and cash from operations. Investing activities cover CapEx and acquisitions. Financing activities cover debt issuance and repayment, equity and dividends. The sheet ends with net change in cash and beginning and ending cash.